# Test plan for an EFS webhook handler

The handler under test belongs to a platform that offers Enterprise Frontier Safeguards (EFS) to its customers on Claude Platform. It receives `user_profile.program_status_updated` events and updates local records. Every case uses this payload as its fixture:

```json
{
  "type": "event",
  "id": "whe_8c1d3e7a2f9b4d6e0a5c7f1b3d9e2a4c",
  "created_at": "2026-11-20T17:02:41Z",
  "data": {
    "type": "user_profile.program_status_updated",
    "user_profile_id": "uprof_011CZkZCu8hGbp5mYRQgUmz9",
    "id": "uprof_011CZkZCu8hGbp5mYRQgUmz9",
    "organization_id": "org_011CZkZBj9RsYd3wNcHvKq6t"
  }
}
```

**Case 1: the handler looks the status up.** No status appears in the payload. Assert that the handler reads `data.user_profile_id`, calls `GET /v1/user_profiles/{id}` with it, and takes the status from `programs.efs` in the response.

**Case 2: every status value is handled.** Stub `programs.efs.status` with each of its three values in turn: `pending`, `active`, and `rejected`.

**Case 3: one feature is off.** Stub `status` as `active` and `features.cmek.status` as `inactive`. This state is valid, because a feature can go `inactive` while the overall status (`Programs.Efs.Status` in C# and Go) remains `active`. The `cmek` feature lets the customer's traffic use an encryption key that the platform or the customer holds, so the record must show that option as unavailable. Repeat the case with `storage`, which does the same for a bucket that the platform or the customer holds.

**Case 4: repeats with fresh IDs.** Send the fixture twice, changing only the top-level `id`. A single change can generate several events that differ this way. Assert that the customer is notified once.

**Case 5: nothing visibly changed.** Return the same `programs.efs` as the stored copy. Such events do occur, so the handler must succeed without logging an error.